Pausing between turns to add a question or adjust the token limit is possible with the beta tool runner in the Claude API's Ruby SDK. Nothing from the finished turn has to be recorded by hand, because the runner appends the assistant message and tool result before handing control back. The stepping method is `next_message`. A follow-up goes in through `feed_messages`, while in-place parameter changes go through `runner.params.update(...)`.

```ruby
runner = client.beta.messages.tool_runner(
  model: Anthropic::Model::CLAUDE_OPUS_5_6,
  max_tokens: 1024,
  max_iterations: 10,
  tools: [GetWeather.new], # a tool class defined earlier
  messages: [{role: "user", content: "What's the weather in San Francisco?"}]
)

runner.next_message
runner.feed_messages({role: "user", content: "Also check Boston."})
runner.params.update(max_tokens: 2048)
```